The 2026 State of AI Agents Report, a guide on claude.com, argues that enterprise optimism about AI agents is a significant signal. Its reasoning is that larger organizations typically move more cautiously, with longer evaluation cycles, stricter governance requirements and higher bars for proof of value. Strong confidence from such companies therefore suggests, in the report's view, that they are seeing results at scale and not just in pilots. The report adds that enterprise adoption drives vendor investment in security, compliance and integration capabilities that eventually benefit organizations of all sizes.